A freight company prototyped its shipment analysis agent in Python and is now porting it to a Go service, with a Java version planned for another team. The engineer doing the port needs to know how to spell the field that says where an attached file lands in the sandbox.

In Claude Managed Agents (beta), that field on a file resource is the mount path, and its spelling depends on the SDK language:

| SDK | Field name |
|---|---|
| Java, PHP | `mountPath` |
| C#, Go | `MountPath` |
| Others, such as Python | `mount_path` |

The Go service therefore sets `MountPath` on each entry in `Resources`, and the Java team uses `mountPath`. The behavior is identical in each language: a value of `/shipments.csv` places the file at `/mnt/session/uploads/shipments.csv`.